Nkechi copied her invoice-matching agent under a new name, thinking that a second agent was the way to make its commands run on the accounting firm's own machines. Now every prompt edit has to be made twice.

The copy is unnecessary. In Claude Managed Agents (beta), the model, prompt and tools belong to the agent, while the environment decides where tools and code run. For a self-hosted sandbox, she keeps the original agent, creates a `self_hosted` environment, and references that environment's ID in new sessions and deployments.

The environment needs a worker, a program she runs that carries out the agent's bash and file tool calls and returns each result. The worker authenticates with an environment key generated in the Claude Console. On Claude Platform on AWS and Claude Models on Google Cloud (Anthropic managed), it uses the platform's credentials instead.